To see a payroll run as a whole, an owner using Anthropic's Small Business plugin gets the dates, headcount, hours by type, costs, a prior-period comparison and a flag count in one place. The payroll-prep skill's sample looks like this:

```
Pay period      Mar 2 – Mar 15
Pay date        Mar 20

People                    5
Regular hours         182.0
Overtime hours         32.0
PTO hours              16.0

Gross wages       $ 9,840.00
Employer taxes    $   812.00
Total cash        USD 10,652.00

Prior period      $ 8,960.00   (+9.8%)
Open flags                 2
```

The skill's run sheet format names this template the totals block.